**Code review: the workshop agenda resource (MCP Python SDK, version 2)**

This change adds a resource, meaning data that the MCP server offers for people to attach to a message, to the room-booking server. The approved code is below, followed by the review comments.

```python
@mcp.resource("agenda://spring-workshop", mime_type="text/markdown")
async def spring_workshop_agenda() -> str:
    """Start and end time of each talk at the spring workshop."""
    response = await api.get("/events/spring-workshop/agenda")
    response.raise_for_status()  # stop if the booking system returns an error
    return response.text
```

**Structure.** The shape is right: a function returns the agenda, and `@mcp.resource()` sits directly above it with the resource's address. The docstring says what the data is.

**Address.** An earlier draft began the address with `https://`. The MCP specification says to start a resource's address with something else, unless an app could fetch the data straight from the web without the MCP server. This agenda comes out of the booking system by way of our server, so `agenda://` is the appropriate choice.

**Format label.** The `mime_type` argument sets the MIME type, a standard label for the format of the data. The agenda is written in Markdown, and `text/markdown` tells Claude Code so.

**Error handling.** After `api.get()` asks the booking system for the agenda, `response.raise_for_status()` halts the function if the booking system returned an error. Keep that line ahead of `return response.text`.

**Access.** Nothing in this function checks who is asking. A resource without such a check should be added only when everyone who can connect to the MCP server is allowed to see the data it returns. Confirm that this holds for the agenda before merging.